`sandbox_egress_restricted` is an error code that the Claude Admin API's Reveal Tunnel Token endpoint, `POST /v1/organizations/tunnels/{tunnel_id}/reveal_token`, can return. It arrives with HTTP status 403 and appears as the value of `error.details.error_code` in the response body. The general HTTP errors that any method can return are also possible. The endpoint, which returns an MCP tunnel's connection token, is deprecated and will be removed after a migration window.